**Finding the paused requests after a Claude batch ends**

A batch result marked `succeeded` can still hold an unfinished turn when the Resumable Messages beta (`resumption-2026-10-08`) is enabled. To sort the paused requests from the rest, go through every `succeeded` result from the Message Batches API and apply two tests to its message. First, `stop_details` must include `resumption`. Second, the `type` of that `resumption` value must equal `available`. A message that passes both has paused, and the resumption token to send back sits in the `token` field.